Organizations that use profile containers on Windows should try a single device before delivering an `sshClientPath` value that starts with `%LOCALAPPDATA%\` to more of them. The form of the profile folder matters for SSH remote sessions: if the user's profile folder is a UNC path, Claude Desktop refuses it. The refusal and the advice to test both concern the setup that Claude Desktop 4.4212.0 or later offers for an OpenSSH client under `AppData\Local`, known as a per-user OpenSSH client.